**Do cloud sessions get a bigger tool-output allowance than local ones in the Compliance API?**

*A long generated script ends abruptly in a local transcript, and I figured remote transcripts would hold more.*

The limit is identical for local sessions (on users' machines) and remote sessions (in the cloud). By default, Compliance API session transcripts truncate each `tool_use` input, meaning what Claude passes to a tool, to 10,000 bytes. Each `text` entry in a `tool_result`, meaning what the tool returns, gets the same 10,000-byte cap. The cap applies to every input or entry individually. You can get up to about 1 MiB for each on request, but anything longer than that is still cut short.